**Why an MCP tool's error message matters**

An MCP server gives Claude tools to call. When one of those tools fails, the server sends Claude an error message. The code behind the tool is invisible to Claude, so the text of that message is the only evidence Claude has about the failure.

Consider an MCP server for booking meeting rooms. It has two tools that use a company's booking API: `find_available_rooms` lists each available room's name and ID number, and `book_room` books a room by its ID. A staff member asks for room 612 at 10 a.m. tomorrow, Claude passes 612 as the room ID, and this comes back:

```plaintext
Error executing tool book_room
```

At least three causes fit that line. The ID might be wrong, the room might already be booked, or the booking API might be down. Each cause calls for a different response, and Claude can only guess which one applies.

A better message carries two pieces of information:

```plaintext
Error executing tool book_room: No room has the ID 612. Call find_available_rooms to look up the room's ID.
```

"No room has the ID 612" states what went wrong. The sentence after it states what to do next. With both in hand, Claude can call `find_available_rooms`, learn that "Room 612" is only the name on the door and that the ID is 17, and book again with 17.

Every error message from an MCP tool should have these two parts. Anthropic's guide to writing tools recommends that the next step be specific. When the right step is unclear, ask who can fix the problem. Three common answers are Claude, the person using Claude, and neither of them.